`allowed_hosts` and `allow_mcp_servers` are the two environment networking settings that clear a host-related 400 error at session creation in Claude Managed Agents (beta). The error occurs under `limited` networking when the agent declares a Model Context Protocol (MCP) server whose host is missing from `allowed_hosts` (Java, PHP: `allowedHosts`; C#, Go: `AllowedHosts`). Adding the host to that list satisfies the check. Setting `allow_mcp_servers` (Java: `allowMcpServers`; PHP: `allowMCPServers`; C#: `AllowMcpServers`; Go: `AllowMCPServers`) to `true` turns the check off instead.